An automatic raise shows up in a Claude API spend summary row only when the effective limit comes from the member's own per-user limit (a `source` of type `user`) and that limit actually has an automatic raise. In every other case the value is `null`. The raise shown belongs to the limit that `spend_limit_id` points to. In the beta organization API, this information is the `auto_raise` field of `BetaSpendSummary`.